**Deactivate** and **Reactivate** are two menu options that Claude for Government release 2026.11.24.1 added to the **Users** page. They were placed in the menu on each card of that page. The options are for accounts that the directory doesn't manage, so they don't cover directory-managed accounts.